`github_repository` is a session resource type in Claude Managed Agents (beta), and it also delivers skills, the `SKILL.md`-based packages of instructions that give an agent domain expertise. As a session with such a mount starts in a cloud sandbox, the platform scans `.claude/skills` at the repository root and makes each skill it finds available to the agent. No upload and no entry in the agent's `skills` array is required. Nothing reviews these skills before they load, so the resource should point only at a repository you trust.